Serializing SDK models to JSON and inspecting objects both improved for Ruby users of Anthropic's SDK on 2025-04-08. The base model gained a `to_json` implementation, and the client's `.inspect` output was improved. The client also began supporting Ruby's rightward assignment (`=>`), and unions, types with several possible forms, were implemented. These features were part of the Anthropic Ruby SDK's alpha release 0.1.0-alpha.1.